The `ncr-writeup` skill in Anthropic's Claude for Manufacturing plugin links a nonconformance report (NCR) to the escape notification, the notice sent to a customer. If containment placed any suspect parts at or past a customer, Claude is told to draft that notification as the immediate next output, with the required content and the contractual clock stated at the top. It is chained straight off containment so that nobody has to remember it separately against a 24 to 48 hour window. The skill says missing that window is a bigger problem than the defect.